**Counting the error checks in three Go streaming patterns for the Claude API**

The Claude API Go SDK has three streaming patterns, and each reports errors in different places. Counting the checks is a quick way to audit unfamiliar code.

*Printing text: one check.* A `for stream.Next()` loop that only prints text deltas needs its test after the loop:

```go
if err := stream.Err(); err != nil { log.Fatal(err) }
```

*Accumulating a message: two checks.* Because the Go stream lacks `GetFinalMessage()`, the program declares an empty message before the loop and feeds each event into it. `Accumulate` returns an error, which adds a check inside the loop, and the `stream.Err()` test still follows the loop.

```go
message := anthropic.Message{}
for stream.Next() {
    if err := message.Accumulate(stream.Current()); err != nil { log.Fatal(err) }
}
if err := stream.Err(); err != nil { log.Fatal(err) }
```

*Streaming tool runner (beta): two checks, one per loop.* The runner is the helper created by `client.Beta.Messages.NewToolRunnerStreaming` that runs tool calls for the application. Ranging over `runner.AllStreaming(ctx)` produces `events, err` pairs, and ranging over `events` produces `event, err` pairs. Both `err` values are tested at the top of their loops.

```go
for events, err := range runner.AllStreaming(ctx) {
    if err != nil { log.Fatal(err) }
    for event, err := range events {
        if err != nil { log.Fatal(err) }
        fmt.Print(event.Delta.Text)
    }
}
message := runner.LastMessage()
```

The `fmt.Print` call in the runner pattern needs no guard, since `event.Delta.Text` is empty whenever the event is not a text delta.